Getting "What is the capital of France?" answered on the console through the Claude API TypeScript SDK is a two-step job. Step one sends the question as a user message to `claude-opus-5-6`, with `max_tokens` at 16000, and waits for the result. Step two walks through the returned blocks and prints the text ones, testing `block.type === "text"` before touching `block.text`. The method that does the sending is `client.messages.create`.

```typescript
// Step one: send
const response = await client.messages.create({
  model: "claude-opus-5-6",
  max_tokens: 16000,
  messages: [{ role: "user", content: "What is the capital of France?" }],
});
// Step two: print text blocks
for (const block of response.content) {
  if (block.type === "text") console.log(block.text);
}
```